# Review notes on a rollout plan for Claude Desktop on 3P

The plan under review configures Claude Desktop on third-party (3P) from the Enterprise Admin Console, where an organization's configuration for the app lives in its settings on claude.ai. Four items need changes.

**"Stand up a bootstrap server before launch."** Remove this task. A bootstrap server delivers configuration to devices that point to it. With the console, administrators edit the configuration in a browser, and neither a bootstrap server nor a mobile device management (MDM) profile is needed.

**"Script single-setting updates through the Admin API."** Rework this. The Admin API route replaces the whole configuration as one nested JSON document, so the script should send a complete configuration each time. The console's other two input methods are entering each value in its field and importing a configuration file. For an occasional change to one setting, the field is the more direct choice.

**"Users will approve each new value on their devices."** Delete this step from the training material. Values that an administrator sets in the console don't need the user's approval, so any review has to happen among administrators before a value is set.

**"Keep a small MDM profile with app-behavior keys only; the console then controls everything."** The first half works, and the second half overstates it. With a profile made up only of app-behavior keys, the console's configuration does apply, but the keys that Claude Desktop takes from the profile alone are an exception. List those keys in the plan and assign them to whoever maintains the profile.